**"Failed to call tool" after a permission change**

Members of a marketing agency on a Claude Team plan keep reporting the same message, "Failed to call tool", when they ask Claude to send something in Teams. Jonas, the Owner in Claude, learns that the Microsoft Entra administrator deliberately revoked the Teams messaging permissions last week.

The error fits that change. After a Microsoft permission is revoked, a tool in Claude's Microsoft 365 connector that needs it can fail with an error such as this one.

On Team and Enterprise plans, Jonas can keep Claude from trying the tool by also blocking it:

1. Go to **Organization settings > Connectors**, open the menu in the **Microsoft 365** row, and select **See details**. If tabs appear, open **Tools** or **Configuration**.
2. Find **Tool permission restrictions** or **Tool permissions**.
3. Select **Blocked** in the tool's row.